# True or False: A Self-Test on Managed Agents Multiagent Sessions

In Claude Managed Agents (beta), a multiagent session lets a coordinator agent delegate to subagents. Judge each statement before reading its answer.

**1. Agents that share a filesystem also share conversation history.**
False. The container and filesystem are common to all agents in the session, but each agent runs in its own thread, an isolated event stream with a history of its own.

**2. A subagent's model and tools are set by its own config.**
True. The same goes for its system prompt, MCP servers and skills.

**3. A follow-up to an earlier subagent must restate everything it did before.**
False. Threads persist, and the subagent retains its previous turns.

**4. A roster of subagents is the best tool for 400 documents.**
False. A dynamic workflow run copes better with that many pieces. Any agent whose work divides into independent pieces should have workflows as well, with a line in its `system` prompt saying when to start a run.

**5. A specialist team that a user requested should disable workflows when it handles items singly.**
False. A requested team keeps workflows on. Disabling them applies to one agent that delegates a single question's reading to copies of itself.

**6. A Q&A agent may consult an advisor mid-turn without breaking the advice against extra passes.**
True. Extra passes are model steps that check or redo an answer, and an advisor is a separate choice. A check in application code that calls no model, such as confirming that quotes match the cited text verbatim, is also fine, and a failing answer can return to the same session a few times at most.